Support engineers at Firecrawl now carry their own tool requests from the initial ask to a merged fix inside one thread, Anthropic's case study says. Cofounder Eric Ciarla's account is that one teammate can open an investigation in Slack and another can steer it, because the working context stays visible, which lets the AI session serve as part of a handoff. The product behind this way of working is Claude Tag, Anthropic's agent for team channels.